**Q: So my bot broadcasts some setup info over the Zoom Video SDK command channel right at the start of a session. I figured anyone who shows up ten minutes later gets the backlog, kind of like scrolling up in a chat. Do they?**

They don't. Commands on the Zoom Video SDK command channel are not persisted. The Linux guide in the partner-built Zoom plugin, part of Anthropic's knowledge-work-plugins repository, states the consequence directly: "late joiners won't receive previous commands."

If your bot calls `sendCommand(nullptr, msg)` to broadcast its setup info at the start, a participant who joins afterward will never see that particular message. For a late arrival to get the information over this channel, it has to be sent again after they join, either as another broadcast or as a targeted `sendCommand(user, msg)`.